**We track online shops and some travel sites, and I gather Apify covers both. Does its listing for Claude actually say so?**

Yes, both are named. According to Apify's listing in the Claude marketplace, you can get structured data from social media, e-commerce, search engines, maps, travel sites or any other website. Online shops fall under e-commerce, and travel sites appear by name. The five categories are not a closed list, because the sentence ends with "or any other website." This range of sites is what the listing claims for Apify, which it describes as a marketplace of web scraping and data extraction tools.